**Q: If a Bedrock agent was saved without an effort level, I'd still expect `model.effort` to have a value in Terraform. Is that so?**

Yes. In the Anthropic Terraform provider's `anthropic_beta_bedrock_agent` data source, `model.effort` is always present, because an effort that was not supplied is resolved to the per-model default at save time. It describes how hard Claude works on each inference call and is one of `low`, `medium`, `high`, `xhigh` or `max`. The `model` attribute also holds `id`, the model that powers the Managed Agents agent, along with `inference_geo` and `speed`.